A finance manager is drafting next quarter's budget and has multiplied the company's Slack headcount by a guessed per-person fee for using Claude in channels. She also wants to see which teams generate the cost.

Headcount is the wrong basis for Claude Tag, the Slack integration in beta on the Team and Enterprise plans. Claude Tag is consumption-based, meaning that spend follows how much it is used, regardless of the number of people. A Primary Owner or Owner controls that spend from the usage settings in the admin console. The same page carries usage analytics, including a breakdown of spend per channel, so she can ask an Owner for those figures. Channel tagging is billed to the organization, while direct messages go to each person's own Claude account.